A controller looks at a ledger line that doesn't agree with the subledger and asks who prepared it, when it was posted and which batch it arrived in. These are the details that the first step of the break-trace skill collects. Break-trace is part of the GL Reconciler plugin in Anthropic's anthropics/financial-services repository and traces reconciliation breaks to their source.

To pull the GL (general ledger) side, the skill tells Claude to use the internal-gl MCP and fetch the journal entry or posting that produced the GL line. It lists five details to retrieve: entry id, posting date, source system, batch id and preparer. This record is the ledger's originating entry, which Claude later lines up against the matching subledger transaction to find the attribute that differs.